**Questions and answers: using tunneled MCP servers with Claude**

MCP tunnels are in research preview on Claude Platform. A tunnel routes traffic to MCP servers in your private network through a tunnel stack that you run there.

*Where can a tunneled server be used?*
After the stack is running, you can add the server to an agent while creating a Claude Managed Agents session. Start from the Sessions page of the Claude Console (`platform.claude.com/sessions`) with the tunnel's workspace selected. The Messages API can call the same servers as well.

*Does the tunnel sign in to my MCP server?*
It does not. Carrying traffic and authenticating to the upstream server are separate jobs, and the tunnel does only the first. A server that asks for OAuth or a bearer token needs a credential stored in a vault.

*How do I supply that credential?*
Click **Connect** on the server's card in the **Create session** dialog box. When the card says **Needs vault** in its place, add a vault under **Credential vaults** that holds a credential for the server's URL, which the card displays on its **Resolves to** line. For a server with no authentication, neither prompt calls for action.

*What has to happen before I click Create session?*
Take out any vault that the session has no use for. For a vault that stays, select the checkbox stating that you are authorized to use it. The Console then saves the agent and opens the session.

*How do I know the connection works?*
Ask the agent to use one of the server's tools. A working setup shows the tool call and then its result.